**monday.com in the Claude Marketplace**

Among the listings in the Claude marketplace is one for monday.com, found at claude.com/marketplace/plugins/monday with an "Add to Claude" link. It presents monday.com as project management and CRM (customer relationship management). The headline scope names projects, tasks, portfolios, boards, workflows, milestones, dependencies, forms, dashboards, cross-project portfolio status and critical paths.

The integration itself is called the monday.com AI Connector. According to the listing, it brings monday.com's core platform capabilities directly to agents and AI assistants. Five basic operations are named: searching boards, creating and updating items and columns, assigning owners, setting timelines, and posting updates. The listing says these operations enable a wide range of work management and CRM use cases across teams and departments.

Two uses of the platform are described. In the first, teams of people and agents treat monday.com as a task tracker and project tracking hub. They plan campaigns and events there, track milestones, dependencies and workload, manage approval workflows and request intake, and share status updates across projects and portfolios. In the second, monday.com serves as a CRM in which leads, contacts and deals are managed.

A further group of capabilities goes beyond day-to-day work management. Through the connector, agents can answer questions using monday.com's official knowledge base, plan and build automations and multi-step workflows, run reusable code actions and save them, and configure other monday.com agents.